Claude Models on Google Cloud (Google managed) is partner-operated, and so is Amazon Bedrock. On both, the invoice for Claude usage comes from the cloud provider. Each provider also hosts the official prices. The Google managed platform's prices are at cloud.google.com/vertex-ai/generative-ai/pricing#claude-models, and Amazon Bedrock's are at aws.amazon.com/bedrock/pricing/.